**Q: Claude wants a passkey before it saves my login. I don't have one. Is Google's fine?**

It can be, with one catch: a Google passkey works only in Chrome. The "Ask every time" mode for Claude's saved logins requires a passkey, which you confirm with your face, fingerprint, screen lock, or phone. Claude helps you set one up the first time you save, using Apple Passwords, 1Password, or Google Password Manager.

Choose one that works on all your devices. Anthropic recommends 1Password, or Apple Passwords if you use only Apple devices. Saved logins, which let Claude sign in to websites for you, are in beta and rolling out gradually on Pro, Max, and Ultra plans in the US.